**Q: Does auto mode mean Claude Code just runs everything unchecked? And would it bypass the deny rules we've written?**

A: Neither is true. Auto mode is a Claude Code permission mode in which a classifier model reviews actions before they run and blocks the ones it rejects. Deny rules are independent of that review: a call that a deny rule blocks stays blocked in every permission mode, auto mode included.

Auto mode does run routine tool calls, including `Bash` network requests, without a human in the loop. If you operate a self-hosted environment (public beta on Team and Enterprise plans), pin auto mode only where the session containers have default-deny network egress and the rest of the deployment hardening in place.